A customer writes to Arjun, a support agent at an electronics store, asking whether her purchase went through. She quotes only the store's own order number, and Arjun doesn't have the identifier that Pine Labs assigned.

With Pine Labs Payments Assistant, the plugin that connects Claude to a Pine Labs merchant account, the store's number is enough. It finds an order either by Pine Labs order ID or by the merchant's own reference. It can also search a transaction by ID, and it can pull orders and refunds over a date range. The results show full status and a payment-method breakdown. Arjun gives Claude the merchant reference and asks for the order's status. If he later needs to see last week's refunds, he asks for that date range.